Nadia runs recruiting for a chain of garden centres and spends her mornings switching between a chat with Claude and the system that holds her open roles and applicants. She wants the assistant to work with that system directly, so that she stops copying details from one window to the other.

Her hiring system is Workable, and the Claude marketplace lists a Workable plugin for this purpose. Its tagline reads "Your AI assistant for Hiring and HR — inside Workable". The listing says the plugin connects an AI assistant directly to Workable, and the connection runs through the Workable MCP server, which gives the assistant a set of named tools that work on Workable data. The marketplace page at claude.com/marketplace/plugins/workable carries an "Add to Claude" link, which opens in a new tab.